When a founder asks that an agent touch only certain sites, or ask before running commands, the request does not go into the first build. It is written down with the precise mechanism that implements it, ready for the founder to apply once the session is over. This is the rule of Anthropic's launch-your-agent skill for Claude Managed Agents: beyond the `max_iterations` bound and never-do lines in `system`, boundary concerns are hardening and are filed under Next directions instead of v0.